**Why does one EFS role have `kms:GenerateDataKey` while its near twin only gets `kms:Decrypt`? I'm looking at the two that deal with `slab/`.**

You're most likely comparing the writer with the reader. In Enterprise Frontier Safeguards (EFS, a beta feature) customer-owned storage on Amazon S3, Anthropic writes your Sealed Safety Data through the IAM role whose name ends in `ingest`. It writes under `slab/` and `media/`, and it holds both `kms:GenerateDataKey` and `kms:Decrypt` on your bucket's KMS key.

The role ending in `read` has `kms:Decrypt` and nothing else on the key. It reads objects under `slab/`, `media/` and `slab-manifest/`, and it can list those three prefixes. `slab-manifest/` appears in the reader's permissions but isn't a place where `ingest` writes.